**Better prompt-cache reuse for multi-user Claude Code scripts**

When many users and machines run the same scripted task with `claude -p`, prompt-cache reuse improves if user-specific details such as the auto memory location leave the system prompt and travel in the first user message. Claude Code makes that move only for its default system prompt; setting `--system-prompt` or `--system-prompt-file` causes the option to be ignored. The CLI flag is `--exclude-dynamic-system-prompt-sections`, as in `claude -p --exclude-dynamic-system-prompt-sections "query"`.